During a cricket match, a recap bot's connection times out, and two over-by-over summaries never reach the fan page.

The Claude Managed Agents (beta) SSE stream has no replay, so recovery uses the consolidation pattern: on every reconnect, open the stream, fetch history, and dedupe by event ID. In the Python SDK:

```python
def connect_with_consolidation(client, session_id):
    stream = client.beta.sessions.events.stream(session_id=session_id)
    history = client.beta.sessions.events.list(
        session_id=session_id,
    )
    seen = set()
    for ev in history:
        if not ev.processed_at:
            continue  # still queued: the stream sends it once it's processed
        seen.add(ev.id)
        yield ev
    for ev in stream:
        if ev.id not in seen:
            seen.add(ev.id)
            yield ev
```

The history fetch returns any buffered events emitted during the gap, so both summaries come back as whole `agent.message` events. It cannot return the live-preview events `event_start` and `event_delta`, which carry text during generation. They exist only on the live SSE stream and are never persisted in `GET /v1/sessions/{id}/events` or in any thread's event history.